`policy-drafting`, an employment-legal plugin skill in Anthropic's anthropics/claude-for-legal repository, lists three things it does not do. It does not approve the policy, since a human approves. It does not roll the policy out, because communication to employees is an HR workflow. It does not cover jurisdictions outside the footprint, the states and countries where the company has employees, so it should be re-run if the footprint expands. After approval, the handbook-updates skill takes over, diffing the policy against the current handbook and flagging what changes.